A QA analyst wants to confirm that a new tool wrapper around a helper agent behaves correctly without calling a model each time the checks run.

The support-desk example in anthropics/single-agent-loop-kit added such a file in its v1 change: `tests/test_diagnose_device.py`. It exercises the `diagnose_device` tool, which calls the `diagnostics` subagent and checks its result, and it does so with no model involved. The file covers three cases: the two failure paths and the happy path, meaning the run where everything goes as intended. These tests sit apart from the model-backed eval, which for v1 was run separately with `evals/run_eval.py`.